**Five sources compared: what vendor-check looks for in each**

Anthropic's Legal Productivity Plugin includes vendor-check, a skill that gathers the status of agreements with one vendor. It directs Claude through five kinds of system in the priority order shown, skipping any that is not connected via MCP (Model Context Protocol). CLM stands for Contract Lifecycle Management, CRM for customer relationship management, and NDA for non-disclosure agreement.

| Priority | System | What is searched for | If not connected |
|---|---|---|---|
| 1 | CLM | Active agreements; agreements expired in the last 3 years; those in negotiation or pending signature; amendments and addenda | Note the gap, suggest checking the CLM manually, report findings from other systems |
| 2 | CRM | Account status and relationship type; associated opportunities or deals; contacts for the vendor's legal or contracts team | Skip CRM context and note the gap |
| 3 | Email | Contract-related messages from the last 6 months; NDA or agreement attachments; negotiation threads | Note it, and suggest searching for "[vendor name] agreement" or "[vendor name] NDA" |
| 4 | Documents (e.g., Box, Egnyte, SharePoint) | Executed agreements; redlines and drafts; due diligence materials | Note that storage was not searched |
| 5 | Chat (e.g., Slack, Teams) | Contract requests; legal questions about the vendor; relevant team discussions from the last 3 months | Listed among unavailable sources |

Whatever the combination, Claude is told always to state which sources were checked and which were not, so the user can judge how complete the report is. When no connected system yields any agreement, the skill has Claude report that clearly and ask whether agreements are stored elsewhere.